**`isToolpathValid` and its limits**

`isToolpathValid` in Fusion says a path can be cut, not that it cuts the right place, according to the Claude for Manufacturing plugin's CAD adapter reference, which notes that a path reported valid has cut the wrong region of a part. The reference therefore verifies by geometry, per operation: toolpath points must lie outside the boss for a profile, inside the pocket boundary for a pocket, and within the hole radius for a bore. It records points read, how many satisfy the intent, and pass or fail. A failed operation is fixed or dropped, never timed.